The sequencing team at a research institute has asked Farid, who owns the institute's Claude organization, to add help for deep learning analysis of their single-cell data. He has the download ready but wonders whether anything has to be enabled first.

Two settings do. The download is the scvi-tools skill, also called the scVI-Tools skill bundle, which covers single-cell analysis with scvi-tools and the scVerse ecosystem. Before uploading it in Claude.ai, an Organization Owner on a Team or Enterprise plan opens Organization settings, searches for "Skills" and clicks the first result. There Farid makes sure that the switch for skills and the switch for code execution are both turned on. With both on, he opens the organization's skills and plugins, selects the add button at the top, and uploads the skill ZIP file.